**Q: If I deny someone's plugin in our Claude org's review queue, is it blocked for good? It only needs a small fix, and I don't want to kill it.**

A denial isn't permanent. When you select **Deny** on a publish request in a Claude Team or Enterprise organization, you enter a reason, and the member reads that reason on their plugin's page. The denial closes that particular request. The member can then revise the plugin and submit a new request, which waits under **Requests** in **Organization settings** when **Publishing** is set to **Requires review**. Since the member sees your reason, use it to describe the fix you want.